**Q: I'm fairly new to the Code tab. A teammate made a slide deck right from a coding session. How do I do that? Our company uses a third-party (3P) deployment of Claude Desktop.**

Type `/slides` for a slide deck or `/design` for a design in a local Code session. Claude Desktop v20.3155.1 (2026-12-24) added both commands for 3P deployments.

They depend on your administrator's settings. `artifactsEnabled` has to be on, together with `artifactsDesignEnabled`, `artifactsSlidesEnabled`, or both. If the commands aren't there for you, ask about those settings.

Claude asks for your approval before it saves a deck or design. After that first save, small changes to the one that it saved in the same session don't need another approval.